`claude_tag_user_id` identifies the member that Claude Tag (Claude in Slack) usage is attributed to in the legacy Claude Enterprise report `GET /v1/organizations/analytics/user_usage_report` (scope `read:analytics`). It is a Slack user ID such as `U0123ABCDEF`, not a claude.ai user ID. The field is populated only when `claude_tag_user_id` is in `group_by[]`, and it cannot be combined with `group_by[]=rbac_group_id` or the `rbac_group_ids[]` filter. It is null for usage that is not Claude Tag and for Claude Tag usage not attributed to a single user, for example `monitoring` and `proactive` usage Claude initiated. Per-user rows can therefore sum to less than the Claude Tag total.